The custodian, the firm that holds a household's accounts (for example Schwab), is optional in the `/pre-meeting` skill of Anthropic's Claude for Financial Advisors plugin. If it isn't connected, the skill tells Claude to omit it entirely: no read, no "pending", no gap line, no offer to connect it and no mention in the close. Figures that it would share with the portfolio platform, such as balances and holdings, are taken from that platform. It is named only when the advisor asks what Claude would need, as the accounts, scheduled transfers and open account alerts it would add.